A managed-IT provider keeps a wiki page of how a client's Claude Enterprise organization is supposed to be configured. Nobody trusts it, and a developer wants the client portal to show what really applies today.

The Compliance API's effective-settings endpoint answers that. It returns the data-privacy, security, and capability settings actually in force for a single organization, complementing the directory endpoints that list organizations, users, roles, and groups. It takes a Compliance Access Key (`sk-ant-api01-...`) with the `read:compliance_org_data` scope.

One field needs care when the portal stores the result. The response's `organization_id` is a bare UUID, equal to the organization's `uuid` from List organizations, such as `5a1b2c3d-4e5f-6789-abcd-ef0123456789`. On Activity Feed, chat, and project records, a field with the same name carries the `org_`-prefixed form. Code shared between those records and the settings response cannot assume one format.